Preparing a newsletter, promotion or announcement in Poptin without sending it is the purpose of one skill in the Email Campaigns - Automations.app plugin for Claude. A new draft can be created or an existing one edited, in each case with sender details that have been verified, and the skill instructs that drafting must never include sending the campaign. This skill is `draft-poptin-campaign`.